The interface of a data-cleaning assistant displays whatever Claude writes just before pausing for a long job, as a status line. In some runs the line stays empty, and the developer suspects a parsing bug.

The parser may be fine. The assistant uses async tools on the Claude API, where a slow custom tool call is acknowledged at once and completed later, and Claude pauses by calling the wait tool:

```json
{ "type": "tool_use", "id": "toolu_02", "name": "wait", "input": { "timeout_seconds": 120 } }
```

Claude's text before a `wait` call doesn't always reach the application as a `text` block. The tool loop should therefore accept a response that has this call and no `text` block, and still answer the wait call as usual. For the status line, the app can fall back on what it already knows about its own running job.